**`system_prompt={"type": "preset", "preset": "claude_code"}` (Python)**

The `system_prompt` argument of `ClaudeAgentOptions` in the Python Claude Agent SDK accepts a dictionary that selects a preset. With `"type"` set to `"preset"` and `"preset"` set to `"claude_code"`, the query runs with Claude Code's system prompt. Without this explicit request, a query that sets no system prompt has used a minimal one since v0.1.0.

```python
from claude_agent_sdk import query, ClaudeAgentOptions
import asyncio


async def main():
    async for message in query(
        prompt="Hello",
        options=ClaudeAgentOptions(
            system_prompt={"type": "preset", "preset": "claude_code"}
        ),
    ):
        print(message)


asyncio.run(main())
```